**Q: How many test questions per MCP server eval, and what kind?**

Ten. The MCP Server Evaluation Guide in Anthropic's mcp-builder skill asks for 10 human-readable questions that can be answered using only read-only, independent, non-destructive and idempotent operations. Idempotent means that repeating an operation leaves the same result as running it once. Each question should be realistic, clear and concise, and unambiguous. It should also be complex, potentially taking dozens of tool calls or steps to work through. Finally, every question needs a single, verifiable value as its answer, and you identify that value in advance rather than after the LLM has made its attempt.